A large part of an agent session's cost can come from subagents, so the default model behind them is worth checking. The benefit on the other side is speed: when work runs well in parallel, delegating it can finish the job sooner. Both points apply to setups in which one model plans and directs others, an orchestrator role in which early testers had good results with Claude Fable 5.2.